**Q: I'm new to the claude-md-management plugin. Before I run `/revise-claude-md`, could you walk me through what Claude will actually do, in order?**

The `/revise-claude-md` command, part of the claude-md-management plugin in Anthropic's claude-plugins-official repository, gives Claude five steps to follow:

1. **Reflect:** consider what missing context would have helped Claude work more effectively in the session.
2. **Find CLAUDE.md files:** locate the project's memory files and decide where each addition belongs.
3. **Draft additions:** write brief entries for those files.
4. **Show proposed changes:** present each addition for you to review.
5. **Apply with approval:** ask whether you want the changes applied, and edit only the files you approve.

Editing comes last in this sequence, after you have seen the drafts and given your approval.